The developer of a freelance-project dashboard starts bare runs with just two IDs and keeps each run's label and tags in a side table. Claude Managed Agents (beta, header `managed-agents-2026-04-01`) accepts those details on the session itself, the run of an agent that CreateSession starts. Only `agent` and `environment_id` are required, and the body can carry several more fields.

These are `title` for a label, `async_tools` written as `{"type": "enabled"}`, `resources` such as a GitHub repository, `initial_events` sent at creation, `vault_ids` for vault credentials, `budget` for a spending cap, and `metadata` for key-value tags.

```json
{
  "agent": "agent_abc123",
  "environment_id": "env_abc123",
  "title": "Landing page rewrite",
  "async_tools": { "type": "enabled" },
  "metadata": { "project": "landing-page" }
}
```

With `title` and `metadata` in the create request, the dashboard's label and tags travel with the session.